**Q: Server key is `my.server`. Tool name for `allowedTools` in the Agent SDK: `mcp__my.server__list_issues`?**

Use `mcp__my_server__list_issues`. The Claude Agent SDK names MCP tools `mcp__<server-name>__<tool-name>`, and characters in the server name such as `.` and spaces are replaced by `_`. The key in `mcpServers` stays `my.server`, while the tool name carries an underscore:

```typescript
allowedTools: ["mcp__my_server__list_issues"]
```

A key without such characters passes through unchanged, so `github` gives `mcp__github__list_issues`.

Servers provided by a plugin differ again. For those, `<server-name>` takes the plugin-scoped form and starts with `plugin_`. To confirm an exact name, look at the `tools` array in the `system` init message.